**Q: Our admin says my Claude Code endpoint has to be "pinned" before it will work. What does that mean?**

The term comes from the managed `allowedProviders` setting, which lists the services a machine may use to reach Claude and requires Claude Code v2.1.285 or later. A pin is the value of an endpoint variable that an administrator has set in a managed `env` block. Pins come into play when a session sends a provider's traffic somewhere other than that provider's own service. Claude Code then compares the session's value for the variable with the pinned value and admits the session only if the two are the same. If your value differs from the one in managed `env`, Claude Code doesn't admit the session.